An agricultural cooperative has just set up a fresh Claude workspace for its crop-report pipeline. Ingrid, the cooperative's only developer, needs the pipeline's non-human identity to become a member of that workspace, and she wants to do it from code.

Ingrid should call Create Service Account Workspace Member in the Claude API's beta organization API. It sends a POST to the workspace's service accounts collection:

```
POST /v1/organizations/workspaces/{workspace_id}/service_accounts
```

The path matches the one used for listing members; the POST method is what makes it a create operation. Only `{workspace_id}` has to be filled in within the URL. For credentials, the endpoint requires an OAuth access token with the `org:admin` scope. Ingrid can run `ant auth login --scope org:admin` to get one, or use a workload identity federation rule. An Admin API key would not work here, as the endpoint does not accept one.